**Q: Our portfolio system can run reports, but it doesn't return holdings. What will the alts brief be able to get out of it, and what happens to the gaps?**

Very little comes from a system like that. In the alts-brief skill of Anthropic's Claude for Financial Advisors plugin, a portfolio system that runs reports but returns no holdings supplies at most the household's current value. The cash balance and the investment policy statement (IPS) target for alternatives are therefore marked "not available" from it, which is the marker for a field that a platform answered without. To close those two gaps, the "For the advisor" part of the brief (Step 6) asks the advisor for both the cash balance and the IPS target.